**Nano Banana 2 in the QuickDesign skill**

Nano Banana 2 is the model covered by `nano-banana-2.md`, a model page in the QuickDesign skill of the `quickdesign` plugin in the GitHub repository anthropics/claude-plugins-community. The page identifies it as Gemini 2.5 Flash Image, with slug `nano-banana-2`, category `image_edit`, provider fal or kie, and status primary. It is the default for image edits, multi-reference product composition, angle changes and state changes. The skill calls it cheap (about 12 credits per 2K edit), fast, and the canonical pre-stage for any UGC (user-generated content) video that needs a custom first-frame composition.